One logging pipeline should take in logs from VPNs, routers and other edge and core network devices, plus hypervisors, SaaS applications, build systems and an organization's own AI agents, according to Anthropic Cybersecurity Lead Michael Moore's December 2026 guidance for defenders. Network devices matter because they usually have no endpoint detection and response (EDR) telemetry, and attackers go after them on purpose. The finding about that deliberate targeting comes from Mandiant.